**The usage-limits check and its `spend.metered` event**

Claude Code's usage-limits check, which runs at startup for example, produces its own `spend.metered` event in the Claude apps gateway's audit log. That event has no group, and it shows one output token at most. It isn't a sign of misconfigured group logging. Admins who are looking for spend missing from a group's total, by scanning for events without a `billing_group` field, can ignore it and focus on the developer's other ungrouped events. Per-group spend logging requires Claude Code v2.1.327 or later.